Four web problems are grouped together for developers who debug a Zoom virtual-agent integration. One is an undefined `window.zoomCampaignSdk`. Another is a Content Security Policy (CSP) that blocks the SDK. The remaining two are a campaign that does not trigger and the behavior of third-party links. All four appear in "Web Common Issues," the web troubleshooting page of the virtual-agent skill in the Zoom plugin. That plugin for Claude is partner-built, and its files are in Anthropic's GitHub repository named knowledge-work-plugins.